**So, odd one: I named my MCP server `widgets` and it's stopped loading in Claude Code cloud sessions. Would sticking an underscore on the end fix it?**

An underscore won't help. Claude Code 2.1.285 made `widgets` a reserved MCP server name in cloud sessions and on self-hosted runners. In those environments your own server no longer loads under that name, and the same goes for a close spelling such as `widgets_`. The fix is to rename the server, choosing a name that isn't just a near variant of `widgets`.